# Design note: command-line deny rules and split-pane teammates in Claude Code

## How the rules travel

A Claude Code agent team has a lead session and teammates, and the **Teammate mode** setting decides whether a teammate runs in a split pane or in-process. When the lead has deny rules that were given on the command line, Claude Code hands them to a split-pane teammate by placing them on the teammate's own command line.

## The stop condition

Claude Code stops when the teammate would read one of those rules differently. The teammate is not started, and this message appears:

```text
The deny rule "<rule>" cannot be handed to a teammate intact, so the teammate was not started. Remove that rule or move it to permissions.deny in settings, then try again.
```

The message itself names two remedies: dropping the rule, or relocating it to `permissions.deny` in settings.

## The in-process route

An in-process teammate runs under the lead's live deny rules. To switch, run `/config` in the lead session and set **Teammate mode** to `in-process`. The row may say `overridden` and already display `in-process`. In that case, cycle through the values until you arrive back at `in-process`. Then ask Claude to start the teammate again.

## The lasting side effect

`/config` saves the choice in your user settings. Any later session that takes `teammateMode` from user settings will therefore start its teammates in-process as well. To get split panes back in a later session, set **Teammate mode** to the value you used before, which is one of `auto`, `tmux`, or `iterm2`.